A logistics company runs its route-planning software on AWS and pays for infrastructure there. The developer adding Claude to write driver briefings would like to avoid setting up separate billing, and she finds two AWS options with similar-sounding purposes.

Both let her keep the account and billing she already has. They differ in who operates the service:

- **Amazon Bedrock** is operated by AWS, inside the AWS security boundary.
- **Claude Platform on AWS** is operated by Anthropic and billed through AWS Marketplace.

The deciding question is which operator the company prefers. If it wants AWS to run the service that serves Claude, Amazon Bedrock fits. If it wants Anthropic to run the service while charges arrive through AWS Marketplace, Claude Platform on AWS is the match.